Members of a Slack channel can adjust Claude Tag for their own channel, provided they are in the Claude organization. They can edit the channel's plugins, its instructions and its `How Claude participates` choice, unless an Owner or a Claude Tag admin has blocked member edits. The way in is the `Configure` link in the footer of Claude's replies, which Grid-shared channels do not have.